**What a memory version is for**

A memory version is the unit of history in a Claude Managed Agents memory store, the beta feature that gives agents persistent memory across sessions. Each mutation to a memory produces one, it carries an ID of the form `memver_...`, and it is immutable. Developers use versions in two main ways: auditing who changed what and when, and inspecting or restoring an earlier snapshot of a memory.